**One constant or two in a cost calculator?**

While writing a small estimator for a real-estate listing generator, a freelancer wants his numbers to line up with Anthropic's "Optimizing for cost and intelligence" guide. He has set aside separate input and output price fields for Claude Sonnet 5 and Claude Sonnet 5.5.

For matching the guide, one pair of values fills both. The Claude Sonnet 5 figures use $2 USD per million input tokens and $10 USD per million output tokens. The Claude Sonnet 5.5 figures from the September 24, 2026, runs use the same two prices.

A job with 3 million uncached input tokens and half a million output tokens therefore prices at $6 plus $5, or $11 USD, on either model. Cached tokens need their own field per model. The September Claude Sonnet 5.5 figures use $0.10 USD per million cache-read tokens.